# Decision Guide: Calibrating Reg Monitor's Coverage, Threshold and Cadence

Reg Monitor, a Claude Managed Agent template in Anthropic's claude-for-legal repository, turns regulatory feeds into a digest. Four choices belong to the deploying team.

**Which feeds can you access?**
If you have only free sources, keep the default: the `feed-reader` worker points at the Federal Register, a free public API that needs no MCP and is workable by itself. If you subscribe to a paid regulatory feed or use direct agency RSS, put those endpoints on the feed-reader's web_fetch allowlist and revise the orchestrator's scan plan.

**Has your footprint changed?**
If so, add or remove entries in the `## Regulators we watch` table of the regulatory-legal configuration, which the `materiality-filter` worker reads. The README describes this watchlist as a coverage assertion you made. A regulator left off it may still publish something material, and that miss counts as "a configuration bug, not a feed bug."

**Does the threshold match your current risk posture?**
The same worker reads `## Materiality threshold`, which has three tiers: always material, review-worthy and FYI. These are your calibration, not law. Set too low, the threshold floods the digest. Set too high, it misses obligations that carry deadlines. If it is stale or was tuned for a different risk posture, the triage is stale as well. Recheck it before enabling scheduled runs.

**How active is your regulatory environment?**
Weekly is the default cadence. Daily runs may be warranted in active environments such as financial services rulemaking cycles or cross-border AI regulation. Either way, set the schedule in your own workflow engine, since the cookbook does not schedule itself.